A ticket titled "modernize file handling" lands on a developer who maintains a Python study-flashcard service and a Go worker beside it. Both were written while file uploads to Claude were in beta.

Moving the Claude Files API integration off `files-api-2025-04-14` is optional and takes three steps. First, drop `anthropic-beta: files-api-2025-04-14` and call `client.files` in place of `client.beta.files`. The stable name is `client.Files` in Go and C#, `client.files()` in Java and Rust, and `$client->files` in PHP. Second, replace `after_id`/`before_id` loops with the `page`/`next_page` cursor or the SDK auto-pagination helpers. Third, read `expires_at`, where `null` means no expiration.

```python
files = client.files.list()
```

Keeping the beta namespace works only on SDK releases that no longer send the header, starting with Python 1.2.0 and Go 1.68.0. Earlier releases send it from that namespace even when no beta names are passed.